An analyst at a benefits brokerage is new to a regional healthcare market. He needs to find the organizations involved, see how they connect to one another, and then look at in-network rates for different kinds of care. He has been treating these as three separate research jobs.

With the Turquoise plugin for Claude, all three run against the same body of data, Turquoise Health's healthcare pricing data. The plugin lets a user search across healthcare entities, explore how those entities relate to each other, and analyze in-network rates across service categories. Its tools include explore_knowledge_graph and five rate tools whose names point to medical, drug, professional, lab and device rates, such as analyze_medical_rates and analyze_lab_rates. He adds the plugin from its Claude Marketplace listing with "Add to Claude."